A chief financial officer is budgeting for his investment firm's Claude program and has penciled in oversight as a single setup cost in the first quarter. The program manager asks whether that is enough.

Anthropic's guide "The AI Investment Firm" treats it as an ongoing commitment. It says firms need to establish governance that addresses three questions: who can publish skills (the team's methods written down for everyone to run), what data each workflow can reach, and who owns the results. The guide adds that this investment "continues throughout the life of the program." The budget should therefore carry governance for as long as the program runs, rather than as a launch item. The same three questions also appear among the guide's conditions for moving from its third maturity level, "Department KPIs", to the fourth, "Core business processes".